**Q: Clinical trial protocol template in anthropics/healthcare: what counts as an expected adverse reaction, and how is it collected?**

Expected adverse reactions are adverse events (AEs) known to occur for the study intervention being studied. That definition comes from section 8.3.3.3 (Expectedness) of `FDA-Clinical-Protocol-Template.md`, an asset of the clinical-trial-protocol skill in Anthropic's anthropics/healthcare GitHub repository. The template is a suggested format for Phase 2 and 3 trials run under an FDA Investigational New Drug (IND) or Investigational Device Exemption (IDE) application. It says these reactions should be collected "in a standard, systematic format using a grading scale based on functional assessment or magnitude of reaction."